**Starting or continuing a Redocly docs project with Claude**

When a user asks Claude to set up Redocly in a repository, to create a docs site or to document an API, one skill is meant for the request. It covers the setup, writing, previewing and publishing of documentation with Redocly, and it applies to Redocly projects that already exist as well. That skill is `redocly`, part of the Redocly plugin listed in the Claude marketplace on claude.com.